`/plan` and `/subtask` work from mobile and web in a Claude Code Remote Control session from v2.1.345, as long as feature-flag fetching is on. In the Claude app or at claude.ai/code, pass the task as an argument right after the command name:

```text
/plan fix the auth bug
```